An observability engineer at a retailer sees an error entry from Claude in Outlook and wants to line it up with the trace of the same session. Her query joins on `session.id` and returns nothing.

The values match, but the attribute names differ. On diagnostic log records that the Claude for M365 add-in sends to a custom OpenTelemetry collector, `session_id` has the same value that spans carry as `session.id`. Likewise, `surface` matches `agent.surface` on spans, and `vendor` matches `agent.vendor`. Her join should pair the log's `session_id` with the span's `session.id`. To see whether the errors cluster in one environment, she can group by `office.platform`, the Office platform, and by `office.host_detail`, which in Outlook gives the Outlook client. Those two appear only when the add-in recorded them, so some records will lack them.